**Filtering Claude Code metrics when the backend ignores resource attributes**

Some observability backends don't index OpenTelemetry resource attributes. Metrics from Claude Code sessions signed in through the Claude apps gateway can still be filtered there by custom label, because Claude Code writes each label onto each metric data point as well as the resource. Metrics cardinality control can disable the copy. The labels in question are those an administrator defines in `gateway.yaml` under `telemetry.resource_attributes`, for example `service.namespace: claude`.